Priya Raman leads a small design studio and has been reading through the files of the productivity plugin in Anthropic's knowledge-work-plugins GitHub repository. Where she expected the name of the app her team tracks work in, she keeps finding words prefixed with two tildes, and she wonders whether something failed to fill in.

Nothing is missing. Plugin files use `~~category` as a placeholder for whatever tool the user connects in that category. When Priya reads

```
~~project tracker
```

she should read it as "the project tracker that this user has connected." That might be Asana, Linear, Jira, or any other project tracker with an MCP server. The placeholder names the kind of tool, and the tool she connects is what it stands for.